**Q: I'd heard remote MCP servers only work in real-time calls, and that batching them adds a surcharge. True?**

Neither part is right. The Message Batches API accepts `mcp_servers`, the parameter of Claude's MCP connector (beta) that points a request at remote Model Context Protocol servers. An MCP tool call made through the Batches API is priced the same as one made in a regular Messages API request.

One thing can stop it. If an organization admin has turned off **Allow access to the MCP connector** on the Claude Console's Capabilities page, every batch request that includes `mcp_servers` comes back with an `errored` result. That setting is on by default and exists on the Claude API, Claude Platform on AWS, and Claude Models on Google Cloud (Anthropic managed).